Suppose the shop's copy of a print was Rev A and the document library holds Rev C. That discrepancy is probably the finding and should go into the nonconformance report rather than being settled quietly, because two revisions of one print circulating at once is a real root cause and among the industry's most common. This view, along with the Rev A and Rev C example, comes from the ncr-writeup skill in Anthropic's Claude for Manufacturing plugin.